**My session wrapper builds a clean environment for Claude Code, and now the runner logs "no child output ... releasing". What did I drop?**

Check `CLAUDE_RUNNER_ALIVE_EVERY_MS`. In Claude Code self-hosted environments (public beta on Team and Enterprise plans), the runner starts your wrapper script in place of the Claude Code binary, and the Claude Code process your wrapper launches is the child. The runner sets this variable to the interval, in milliseconds, at which the child reports that it's alive when a turn starts before the child has initialized. If your rebuilt environment omits it, the runner can release the session during that turn and log `no child output for <n> — releasing`. Carry the value over into the child's environment. The variable requires v2.1.309 or later on both the runner and the child.